A Slack timestamp like `1700000000.000100` points to a message only inside a single channel, so a record of which thread a Claude Tag session came from also needs a channel or direct message ID like `C0123ABCDE`. Wrapper scripts in a Claude Code self-hosted environment (Team and Enterprise public beta) may receive both values, plus a link to the thread. None is guaranteed, and the timestamp can be present when the link isn't, so test every variable independently. The runner provides them as `CLAUDE_CODE_REMOTE_SLACK_THREAD_TS`, `CLAUDE_CODE_REMOTE_SLACK_CHANNEL_ID`, and `CLAUDE_CODE_REMOTE_SLACK_THREAD_URL`.